In the customer notes of a photo-printing shop, staff record the ID of each buyer's link to a Claude account. The developer is about to request an additional sign-in scope and fears that every noted ID will go stale as buyers log in again.

The IDs survive. In signing in with Claude, that link is a sign-in connection, and for sign-ins that ask only for sign-in scopes, a later sign-in goes one of two ways:

- With offline access, the approval that lets an app keep its access, the connection keeps its ID and takes the new scopes. The earlier tokens end, so the shop stores only the newest refresh token.
- Without offline access, the connection and its tokens don't change.

Neither case issues a new ID for an existing connection. This is Beta Service behavior, which can change and might not suit production use.